**Was there a talk at Code w/ Claude 2026 about a tiny team topping a classification benchmark? I can't remember what it was called or who gave it.**

Yes. The session at Code w/ Claude 2026 is titled "The 1% problem: How domain expertise + Claude let a 2-person team hit #1 on a global classification benchmark". Its presenter is the CEO and founder of Federation. The session's description places the work in trade compliance and identifies the benchmark in the title as Alibaba's global HS classification benchmark. It also says that the 2-person team built on Claude.